Code that tallies how close a Claude Managed Agents (beta) session is to its 25-child-thread limit will overcount if it includes every entry whose parent is the primary thread. Consultations with the advisor model, which supplies mid-turn guidance, also run in threads that have the primary thread as `parent_thread_id`, but the limit exempts them. They can be filtered out by the `agent` field, which for these threads reads `{"type": "advisor", "model": ...}` and holds the configured advisor model.